**Windows-MCP: footprint and license**

Windows-MCP is described in its Claude marketplace listing as "Lightweight & Open-Source". The listing says that the project has minimal dependencies and that its full source code is available under the MIT license. The software itself is an MCP server that connects large language models to the Windows operating system so that AI agents can perform tasks there.